When jq refuses a session payload from Claude Managed Agents, the cause given by Anthropic's launch-your-agent reference is the agent's `system` prompt, which the payload carries with raw newlines and control characters. The fix it prescribes is Python's JSON decoder with strict mode off:

```python
json.JSONDecoder(strict=False).decode(open('/tmp/resp.json').read())
```

The file `/tmp/resp.json` comes from adding `-o /tmp/resp.json -w '%{http_code}\n'` to the curl command, a pattern the reference recommends so that errors are readable. Its rule in short is Python, not jq, for these responses.